Every item submitted to the Claude API's Message Batches API for asynchronous processing needs a name of the developer's choosing and the Messages API parameters to run. In the Anthropic Python SDK, the name goes in `custom_id` and the parameters go in `params`. The type that pairs them is `Request`, and the batch's `requests` list is made of these objects.

```python
from anthropic.types.message_create_params import MessageCreateParamsNonStreaming
from anthropic.types.messages.batch_create_params import Request

topics = ["tides", "volcanoes"]
requests = [
    Request(
        custom_id=f"topic-{i}",
        params=MessageCreateParamsNonStreaming(
            model="claude-opus-5-6",
            max_tokens=16000,
            messages=[{"role": "user", "content": f"Explain {topic}"}]
        )
    )
    for i, topic in enumerate(topics)
]
```